Writers using a screenplay assistant mostly ask for quick line edits, but now and then they want a plot hole traced across three acts. The developer has been swapping the system prompt for those turns, which alters the prompt that the app caches.

With adaptive thinking on a model such as Claude Opus 5.6, Claude decides per request whether to think, and a single turn can be steered from the user message. For the plot hole, the message ends with a sentence that asks for more thinking:

```text
Why does Mara know about the letter in act two? Please think hard before responding.
```

For a line edit, it ends with `Answer directly without deliberating.` In both cases the cached prompt stays as it is. A system prompt line applies to every turn, so it is the wrong place for a change meant for one message.